**Designing a Co-Browsed Form for Customers and Agents**

In co-browsing, a support agent views the web form that a customer is filling in and guides the customer in real time. The partner-built Zoom plugin (anthropics/knowledge-work-plugins) covers this in its Form Completion Assistant use case, which is built on the Zoom Cobrowse SDK. Its best practices address how help is offered, what the agent may see, and what the agent must know.

Customers ask for help through a button, and the use case recommends three locations for it. One button belongs at the top of the form and should always be visible. Others go at the beginning of each complex section and near confusing field labels.

What the agent sees is governed by a practice called "Privacy First." Masking means hiding a field's content from the agent. Fields should be masked by default and unmasked only if absolutely necessary. The form should display clear indicators when a field is masked, and consent should be obtained before a session starts.

One listed challenge is that the agent can't see validation errors. The suggested solution is a visual indicator that isn't masked, such as a class added to the field's parent element:

```javascript
field.parentElement.classList.add("has-error");
```

Agent training ties these points together. The use case names four topics. Agents need to know which fields are masked versus visible. They need to use the annotation tools, which let them highlight fields on the customer's screen, effectively. They should know when to suggest a break on a complex form, and they should be trained on privacy compliance requirements.